Command hooks in Claude Code are not held to the limits on files, hosts, and credentials that an organization sets in its Bash sandboxing policy. An administrator who has deployed that policy through managed settings, so that the operating system confines Claude's shell commands, still has hooks to account for. Tightening the sandbox settings is not the way to do it, since hooks execute outside them. The key to look at for command hooks is `allowManagedHooksOnly`.